`server_tool_use.input` is `{}` on every call to the advisor tool, the beta Claude Messages API feature where an executor model consults a stronger advisor model. Because it never holds anything, it gives the executor no channel for sending a question or context. The server instead assembles what the advisor sees from the transcript of the conversation.

```json
{
  "type": "server_tool_use",
  "id": "srvtoolu_abc123",
  "name": "advisor",
  "input": {}
}
```